Suppose Claude keeps putting one brand color or one component in the wrong place while working from your design system. The fix is to write the rule down on the item itself, saying how it should be used and when it should be avoided. That written rule is a usage note, and you can leave one for a color, a type style or a component as you review the design system's page. A component's note gets read by Claude before Claude builds with the component. Pro, Max, Ultra, Team and Enterprise plans have design systems in beta.